A build step that has produced a zip archive can publish it from Python as the next version of an organization-owned Claude Enterprise plugin in a `manual` marketplace. The script opens the file with `"rb"`, wraps the handle as `files=[archive]`, and describes the change in `release_notes`. With an Enterprise Admin API key holding `write:plugins`, the Anthropic Python SDK call to the Plugins API is `client.organization.plugins.versions.create`:

```python
client = anthropic.Anthropic()

with open("dist/sales-toolkit.zip", "rb") as archive:
    version = client.organization.plugins.versions.create(
        "plugin_01Hq3vX8kZcN2mB7pR4tY9wL",
        files=[archive],
        release_notes="Adds the call-prep command.",
    )

print(f"id: {version.id}")
print(f"manifest_version: {version.manifest_version}")
```